Access to E164 numbers sent via Zoom's peering API is split across three classic OAuth scopes, according to the scopes reference in the Zoom plugin's oauth skill in anthropics/knowledge-work-plugins. Viewing those numbers corresponds to `phone_peering:read:admin`. Viewing and managing them corresponds to `phone_peering:write:admin`. When the numbers belong to subaccounts, viewing and managing them corresponds to `phone_peering:master`.